**I'm new to administering Claude Desktop on 3P. People keep forgetting to click Connect on the MCP server we deployed. Can the app just log them in by itself?**

It can, under one condition. Set the boolean `oauth.autoConnect` to `true` in that server's `managedMcpServers` entry (a remote server with "Bring your own client" OAuth). Each person is then signed in without pressing Connect, provided your identity provider can do it with no prompt. If it can't, they still press Connect.

The account must carry the user name or email address that the person has in Claude. When the automatic sign-in fails, `main.log` gives the reason.

The entry isn't loaded unless it also has `clientId`, `scope` (with `openid`, unless `authFlow` is `broker`), and `tenantId`, one `authorizationServer`, or `authorizationUrl` with `tokenUrl`.